`claude plugin validate` catches formatting and structure problems in a plugin before it is submitted to Anthropic's directory. Run it in a terminal from the folder that contains the plugin folder:

```
claude plugin validate ./<plugin-folder>
```

The command covers less than the **Validate** step in the developer portal at claude.ai/directory/manage, which runs more checks. The directory's checks look at `plugin.json`, the README, the license, and the rest of the plugin folder.